**How to embed a library of Claude tool definitions in Python**

This procedure follows the Claude Cookbook recipe "Tool search with embeddings", which lets Claude discover tools through semantic search. The goal is one embedding vector (a numeric representation of meaning) per tool. It assumes `TOOL_LIBRARY`, a Python list of Claude tool definitions, and the `sentence-transformers` package.

**Step 1: flatten each definition into text.** A tool definition is structured JSON, so it is rewritten as readable text before any vector is generated. The function below writes a `Tool:` line and a `Description:` line. When the `input_schema` has properties, it appends a `Parameters: ` line of comma-separated entries, and newlines join the parts.

```python
from typing import Any
from sentence_transformers import SentenceTransformer

def tool_to_text(tool: dict[str, Any]) -> str:
    text_parts = [
        f"Tool: {tool['name']}",
        f"Description: {tool['description']}",
    ]
    if "input_schema" in tool and "properties" in tool["input_schema"]:
        params = tool["input_schema"]["properties"]
        param_descriptions = []
        for param_name, param_info in params.items():
            param_desc = param_info.get("description", "")
            param_type = param_info.get("type", "")
            param_descriptions.append(f"{param_name} ({param_type}): {param_desc}")
        if param_descriptions:
            text_parts.append("Parameters: " + ", ".join(param_descriptions))
    return "\n".join(text_parts)
```

**Step 2: encode everything in one batch.** Pass the whole list of texts to SentenceTransformer's all-MiniLM-L6-v2 model in a single call. The model is downloaded from HuggingFace on first use, and its embeddings come back normalized by default.

```python
embedding_model = SentenceTransformer("sentence-transformers/all-MiniLM-L6-v2")
tool_texts = [tool_to_text(tool) for tool in TOOL_LIBRARY]
tool_embeddings = embedding_model.encode(tool_texts, convert_to_numpy=True)
print(tool_embeddings.shape)
```

**Step 3: check the shape.** For the recipe's demo library of 8 tools, the NumPy array has shape `(8, 384)`. Each row belongs to one tool, and each embedding has 384 dimensions.